How does a verifier agent get hold of what an extractor agent produced, given that the two never share messages? In a Claude Managed Agents (beta) multiagent session, the answer is files. The extractor writes its output to disk, and the lead's next task tells the verifier which paths to read and which paths to write to. If the paths are missing, the verifier cannot recover them from the extractor's turns, because each agent's thread keeps a separate conversation history. The thing the threads hold in common is the container's filesystem.